A front-end developer has a screenshot of a button overlapping a menu on the staging site. Describing the glitch in words hasn't gone well, and he also has a file from the designer that he wants Claude to look at.

The prompt box in the Claude Code extension for VS Code, found at the bottom of the chat panel, accepts attachments in two ways. For the screenshot, he copies the image and pastes it straight into the prompt box. For the designer's file, he clicks the **+** button in the prompt box and selects **Attach file**. With the attachments added, he types his question about the overlapping button and sends the prompt with `Enter` or the arrow.